**No Inference hooks item in the claude.ai settings nav**

Scanning the settings navigation in claude.ai for an Inference hooks entry turns up nothing, because the page isn't listed there on its own. A Claude Enterprise Owner or Primary owner finds it one level down, inside the **Data and privacy** page of **Organization settings**. That page has an **Inference hooks** section with a switch that unlocks the settings, labeled **Allow for your organization**. Opening the section leads to the settings page, whose breadcrumb shows **Data and privacy / Inference hooks**.